"How much is it, and when does it have to be paid?" A nurse finishing a night shift in Kochi has misplaced her electricity bill and wants those two answers before she sleeps.

MyBills AI, a Claude marketplace plugin for household bills in India, gets them from the billing company. After she has picked her company and sent the number that appears on her bills, the plugin fetches the bill from that company and shows three details in the chat: the amount, the due date and the name on the bill. The first two answer her question directly. The third lets her see whose name the account carries, so she can confirm that the bill she is looking at is the one she meant to check.